To be told about session events, a C++ application built on the Zoom Video SDK for Linux passes a listener to `IZoomVideoSDK::addListener(IZoomVideoSDKDelegate* listener)`, and it calls `removeListener` to take that listener off again. The listener's type is `IZoomVideoSDKDelegate`. In the Linux API reference shipped with the partner-built Zoom plugin in anthropics/knowledge-work-plugins, all methods of this callback interface have the same form, which is a pure virtual `void` function marked `= 0`. Two of its declarations show the pattern:

```cpp
virtual void onSessionJoin() = 0;
virtual void onCommandChannelConnectResult(bool isSuccess) = 0;
```